**Reference: Anthropic's ready-made plugins for Claude Cowork**

A plugin bundles skills and connectors so that teammates have what they need to get started. Connectors link Claude to work systems, and skills are instruction files for doing specific tasks repeatably. Anthropic publishes ready-made plugins for common roles, and each one matches the connectors that a role relies on with skills for that role's core workflows. Four examples follow.

| Plugin | Connectors | Skills for |
|---|---|---|
| Sales | HubSpot, Close, Clay, ZoomInfo, Fireflies, plus Slack | Account research, call prep, pipeline reviews, competitive battle cards |
| Product | Atlassian (Jira and Confluence), Linear, Notion, Slack | Feedback clustering, PRD writing, sprint updates, competitive teardowns |
| Legal | Box, Egnyte, DocuSign, Slack, Atlassian | Contract review, NDA triage, signature requests, vendor checks |
| Operations | Jira, Asana, Notion | Vendor reviews, process documentation, change requests, capacity planning |

Some entries sound alike and are worth telling apart. Competitive battle cards belong to Sales, while competitive teardowns belong to Product. Vendor checks are a Legal skill, and vendor reviews are an Operations skill. Slack is listed for Sales, Product and Legal, and Notion for Product and Operations.

There are several ways to arrive at the right plugin:

- Browse the plugins, or ask Claude to find ones for your role.
- Ask Claude to bundle connectors and skills you already have into a custom plugin, then share it with your team.
- Build a plugin from scratch when the ready-made ones don't have what you need.

For admins, plugins are the way to distribute an organization's standard set of skills and connectors across roles.